A `GET` request to `https://api.anthropic.com/v1/organizations/workspaces/{workspace_id}/members/{user_id}` fetches the membership of one user in one Workspace. Reading the path from left to right, it goes from `/v1/organizations` to `workspaces`, then the ID of the Workspace, then `members`, and finally the ID of the user. This method and path together make up the Claude API endpoint named Get Workspace Member.